**`project_ids[]`: the spun-off sessions it skips**

`project_ids[]` filters the Claude Compliance API's remote session list (Claude Enterprise) down to projects in the new projects experience, but it doesn't follow every session that originates there. If one of the project's sessions starts a further session for a user, that further session is not in the filtered results. The project's `chats_count` field ignores it too. Threads that run on a user's machine are the exception to this exclusion.